Back from a two-month leave, a mobile developer named Aiko finds a sticky note with the ID of a Claude Code conversation about a half-finished migration. She types `claude --resume <session-id>` with that ID on the same laptop and checks it character by character, but gets:

```text
No conversation found with session ID: <session-id>
```

The age of the session is the likely reason. Claude Code keeps a transcript, the saved record of a session, for a retention period and then removes it according to its retention sweep rules. That period is 30 days by default. A deleted transcript leaves nothing for the ID to match, which makes it one of the common causes of this error, alongside typos, a different machine and duplicate copies.